**Memory tool for sessions spanning days or weeks**

The memory tool in the Claude API lets an agent write notes to persistent external storage, so it can track progress across tasks and sessions without holding everything in active context. It is the context-management primitive worth trying first when an agent's sessions span days or weeks. Two costs need watching. Using memory adds tool-call overhead, and saved notes become stale if the facts they record change. Treat the recommendation as a hypothesis to test on your own agent.